A security lead at a mid-sized logistics company does much of her scripting work in Claude Code. She wants to add tooling there for producing reports, running simulations and detecting risk, and she would prefer an add-on that Anthropic has verified.

The Claude marketplace lists a plugin called Phished that matches this need. It is marked "Anthropic verified," and its listing describes it as "Phished MCP plus reporting, simulation and risk-detection scripts for Claude Code." The plugin therefore has two parts. One is the Phished MCP. The other is a set of scripts covering three kinds of work: reporting, simulation and risk detection. Those three kinds line up with the tasks she has in mind, and Claude Code is the tool they are made for.

She can find the Phished listing at https://claude.com/marketplace/plugins/phished.